For months, Yuki's design-systems team launched Claude Code on Windows with a shortcut that added `\\server\share` as an extra folder, and it worked. After an update, sessions start without the share, although the server is online and nothing in the shortcut changed.

The behavior changed with a version. Before v2.1.257, Claude Code accepted a reachable network path as a working directory. From v2.1.257 on, it refuses network paths without looking them up, since a lookup can contact the named host and, on Windows, send it the user's credentials. An interactive session writes the refusal of a startup path to the debug log, which is why Yuki saw no message.

She changes the launch steps to use a mapped drive letter, which doesn't count as a network path:

```powershell
net use Z: \\server\share
claude --add-dir Z:\
```